Start from where your requests to Claude go, and the bucket type follows. Traffic through Claude Platform on AWS calls for Amazon S3. Traffic through Claude Models on Google Cloud (Anthropic managed) calls for Google Cloud Storage. Callers of the Claude API on Claude Platform, configured in the Claude Console, can choose either provider. The bucket in question lives in your own cloud account and serves as customer-owned storage for Enterprise Frontier Safeguards (EFS), which is in beta.